On sale mornings, a ski-rental booking assistant gets a burst of customer questions, and its calls to the Claude API start failing. The developer's patch sleeps five seconds after any failure at all, even malformed requests that will never succeed.

Too many requests produces an HTTP 429, and the Anthropic SDKs give that status its own exception class, so the waiting can be confined to one clause:

| SDK | Class for 429 |
|---|---|
| Python, TypeScript, Ruby | `RateLimitError` |
| Java, PHP | `RateLimitException` |
| C# | `AnthropicRateLimitException` |

```python
try:
    msg = client.messages.create(...)
except anthropic.RateLimitError as e:   # 429 - back off and retry
    ...
```

Backing off and retrying is the usual handling. One exception applies: a 429 caused by a monthly spend cap is not retryable. The SDK also retries 429s automatically, which `max_retries` customizes.